**Q: I keep seeing `continue_unthreaded` in message thread sample code. What is it for, and what happens if I delete that line?**

It is a fallback setting on the Anthropic SDK helper for message threads (Messages API, beta). The API can refuse threads, for example for an organization with HIPAA readiness enabled. With the option set, the helper then sends that turn and all later ones without the `thread` field. Python spells it `unsupported_request_behavior="continue_unthreaded"`, and TypeScript spells it `unsupportedRequestBehavior: "continue_unthreaded"`.

Delete it, and a `thread_unsupported_request` error reaches your code instead. The option also covers a conversation that the API can't store, where `thread_not_found` recurs right after a replay. Without the option, that conversation gets replayed in full on every turn.